**Q: If the built-in connectors in Claude Desktop on 3P run locally, does that mean our mail and repo content never leaves the laptop?**

That goes too far. In Claude Desktop on third-party (3P) deployments, a built-in MCP server runs as a local process on the user's device and calls the data provider, such as Microsoft Graph or GitHub, from that device. As a result, no data or tokens pass through Anthropic's infrastructure. Whatever Claude reads through the connector still becomes part of the conversation, and the conversation goes to your organization's inference provider. An email or pull request that Claude opens therefore reaches that provider like the rest of the chat.